Data handling eligibility for token counting on Claude Platform is tied to one applicable endpoint. That eligibility has two parts: zero data retention, where Covered Models are subject to restrictions, and HIPAA readiness. The endpoint in question is the one a developer calls to learn a message's estimated input tokens ahead of the actual request to Claude. Its path is `/v1/messages/count_tokens`.